Session start is the one moment at which Claude Managed Agents (beta) scans a mounted GitHub repository for skills in `.claude/skills`. The scan isn't repeated later in that session. A commit pushed while the session is running, whether it adds a skill or edits an existing `SKILL.md`, is not picked up. To give the agent the updated skills, create a new session that mounts the repository.